To gather context and best practices in one place, teams at one software company built Claude projects by the hundreds. The same company saw new engineers reach production sooner through faster onboarding, and its customer success conversations turned from product-focused to business outcome-focused. All three results are reported for HubSpot, the customer platform company, in Anthropic's case study "HubSpot reclaims time for creativity with Claude."